**Our Claude Enterprise MCP tunnel runs on Helm, but we bring our own server certificate. I should still pull the CA fingerprint from the Kubernetes secret, correct?**

Not in your case. When an install uses your own server certificate, the same procedure applies on any deployment, and it replaces the Helm and Docker Compose commands. Go to the directory that holds `ca.crt`, the certificate authority (CA) certificate, and print its SHA-256 fingerprint:

```bash
openssl x509 -in ca.crt -noout -fingerprint -sha256 | cut -d= -f2 | tr -d : | tr A-F a-f
```

Pick the `ca.crt` of the CA that signed the install's deployed `tls.crt`. For a release before 3.0.0, your Anthropic account team provides the fingerprint.